**Five mistaken beliefs about Claude API latency settings**

**"Turning thinking off is free speed."** Thinking is the reasoning that a Claude model does in tokens of its own. On models that accept the setting, removing those tokens usually shortens a task, but no other latency lever trades away as much capability. A large share of quality can go with it.

**"Turning off only up-front thinking speeds up every reply."** Up-front thinking is the thinking that comes before any visible text. Disabling it acts on time to first visible output, and it pays off only where replies would have begun with a long think. It carries a quality risk as well.

**"Either thinking setting can be stacked on per-message effort."** Per-message effort changes how many tokens the model spends between user turns of a conversation while keeping the cached prefix. It may not combine with thinking off or with up-front thinking off, so the pairing has to be checked before a design depends on it.

**"`max_tokens` and a task budget do the same job."** `max_tokens` is a hard stop that the API applies to one response. A task budget spans every request in an agent loop, and it is a count that the model sees and paces itself by, with no enforcement.

**"A good stop shows up in median latency."** A stop is a limit enforced outside the model, such as `max_tokens`, a cap on calls or a task timeout. It belongs above what healthy tasks need, and from there it seldom changes p50 or p90 (median and 90th-percentile times). The worst-case task is the measure of whether it works.